Giving an agent MCP access in Claude Managed Agents takes a pair of entries in the creation request, which is sent to `POST https://api.anthropic.com/v1/agents` with the beta header `anthropic-beta: managed-agents-2026-04-01`. First, declare the server and give it a name:

```json
"mcp_servers": [{ "type": "url", "name": "my-tools", "url": "https://my-mcp-server.example.com/sse" }]
```

Next, add an item to the agent's `tools` array that repeats that name:

```json
{ "type": "mcp_toolset", "mcp_server_name": "my-tools" }
```

The string `my-tools` is written twice, once as the server's `name` and once as `mcp_server_name`. The second item's type is `mcp_toolset`.